**Q: I gave my Cookbook agent team a time budget. Where do I see whether it made the deadline, and when the helpers came back?**

Call `show_timeline(result)` on the dict that `run_team` returned. In the Claude Cookbook Python notebook "Multi-agent teams under latency pressure and budgets" (September 18, 2026), this function prints the run's events in time order: when the lead spawned helpers, when each helper reported and when the lead answered.

```python
result = await run_team(QUESTION, latency_budget_seconds=60)
show_timeline(result)
```

When the run had a latency budget, the "lead answers" line also states the gap in seconds, as either "inside the budget" or "past the budget". A run without a budget gets the same timeline with no such verdict.